A payments-dashboard engineer named Ingrid has tool handlers that read an abort signal, check who the caller is and throw protocol-level errors. She is porting them to the newer library release and needs the new names for all three.

The v1-to-v2 table in Anthropic's mcp-builder skill covers these renames for the MCP (Model Context Protocol) TypeScript SDK:

| v1 (`@modelcontextprotocol/sdk`) | v2 (`@modelcontextprotocol/server`) |
|---|---|
| `extra.signal` | `ctx.mcpReq.signal` |
| `extra.authInfo` | `ctx.http?.authInfo` |
| `McpError` | `ProtocolError` |
| `ErrorCode` | `ProtocolErrorCode` |

The handler's `extra` object from v1 gives way to `ctx` in v2, with the signal under `mcpReq` and the authentication details under `http`. The guide writes the latter with optional chaining, as `ctx.http?.authInfo`. Ingrid can search her code for `extra.`, `McpError` and `ErrorCode` to find the lines that need translating.